Windsor.ai for Web Analytics is a plugin listed in the Claude marketplace, at claude.com/marketplace/plugins/windsor-ai-for-web-analytics. It lets a user ask Claude questions about their website traffic and their organic search traffic, with the data reached through Windsor.ai. The listing opens with the description "Ask about your website and organic search traffic from Claude through Windsor.ai" and offers an "Add to Claude" link.